Staging works, but production doesn't. A weather-alert service uses Claude Platform on AWS and keeps the two environments in separate AWS accounts. In the production account, every single request returns:

```text
Outbound web identity federation is disabled for your account
```

The developer has been rereading the request code, yet the message points to an account setting. When every request to Claude Platform on AWS returns this text, outbound web identity federation has to be enabled with one AWS command:

```bash
aws iam enable-outbound-web-identity-federation
```

Run it once for each AWS account. Having run it in the staging account does nothing for production, which explains the difference between the two environments. If the team later adds a third account for load testing and sees the same message there, that account needs the command as well.